Midway through a session, a live-sports commentary tool sends its agent system-level updates as the match changes. The team hosts the agent server itself and plans to switch to a Claude model that came out after the server version. A developer asks whether their choice of cloud decides if those updates keep working.

The default is the same everywhere. On a self-hosted Claude Managed Agents server, `system.message` events are off by default for a model newer than the server's release, under any `inference.provider` value: `anthropic`, `bedrock`, `vertex`, `foundry` or `gateway`. That holds even with `anthropic` or `bedrock`, where the server usually finds the model with no configuration.

Before turning the events on, the developer should check `system_message_supported`, a setting of the model entries in the server's settings. If the team changes a setting, it restarts its servers.